Is the model wobbling, or is the scorer? A developer of a podcast show-notes generator on the Claude API sees one episode pass on Monday and fail on Tuesday, and cannot tell which part moved.

A simple test separates the two. Save a single model output and run the grader on that identical text twice. Because the output is fixed, any difference in the result comes from the grader.

An eval grader should either be deterministic, giving the same score for the same output, or have its variance measured. If the two runs disagree, grader variance is stacked on top of the model's own variance. The developer then measures how much the grader's results move on fixed outputs and reports that figure with the eval's scores.